The Claude API's context editing beta (`context-management-2025-06-27`) is a pruning mechanism for long-running agents. As turns accumulate, it deletes two kinds of stale content from the transcript: tool results and thinking blocks. The structure of the conversation survives the clearing. Nothing is written in place of the deleted content, so no condensed version of it remains. Producing a summary is the job of compaction, a separate feature. Context editing fits the case where old tool outputs are no longer relevant and the transcript should stay lean.